Halving the time that university instructors spend on grading and giving students personalized help at any hour are the jobs of two products: an AI Grader and an AI Tutor. Both come from Pensive, which Anthropic's case study lists as a small North American company in the education industry. Pensive uses the Claude Platform to create these AI teaching assistants, and its tutor serves students at top universities around the clock.